# Help desk conversation: a private marketplace after lockdown

Two administrators of Claude Desktop on third-party (3P) discuss a ticket.

**Priya:** A team tried to add their private plugin marketplace last week and got "Repository not found or not accessible." Today they can't add one at all.

**Marco:** Those are separate causes. The error means the marketplace's host refused access or the address is wrong. Devices older than Claude Desktop 20.24353.0 word it as "This marketplace could not be accessed. Private repositories are only supported using the GitHub owner/repo format."

**Priya:** And today's problem?

**Marco:** We set `userPluginMarketplacesEnabled` to `false`, so users can't add or use their own marketplaces in the app. It's one of four managed configuration keys that default to `true`. The others are `isLocalDevMcpEnabled`, which governs adding local MCP servers in Settings, `skillCreationEnabled` and `userPluginUploadsEnabled`.

**Priya:** That explains another ticket about Anthropic's official marketplace vanishing.

**Marco:** Yes. The app hides whatever we didn't provision, including marketplaces registered from a terminal, and it won't install or load their plugins. If people need the official one, we provision it.

**Priya:** Did they lose their installed plugins?

**Marco:** No, those stay on the device and load again if we lift the setting. Uploaded plugins and the organization plugins directory were never touched.

**Priya:** How does the team get its private plugins, then?

**Marco:** We add their marketplace to `allowedPluginMarketplaces` with a marketplace credential. That is the way to give users the plugins of a private marketplace.